**Monitor watch deadlines in Claude Code**

Monitor watches always have a deadline as of Claude Code 2.1.271. The deadline is at most 30 minutes, and the figure is 10 minutes in single-prompt `-p` runs. Watches also notify Claude to re-arm. This arrangement replaced the `persistent` option, which had no timeout.